A developer maintains a server that connects his company's scheduling tool to AI assistants. He would like users to see a real interface inside the chat, and he does not want it to work in only one vendor's product.

MCP Apps is the answer Anthropic described on January 26, 2026. It is an extension to the Model Context Protocol (MCP), the open standard for connecting tools to AI applications. MCP Apps lets any MCP server deliver interactive connectors with a rich user interface within any supporting AI product, not just Claude. The condition is that the AI product supports the extension. The same technology powers the interactive connectors in Claude for tools such as Asana, Slack and Figma. For more detail, he can read the announcement titled "MCP Apps - The First Official MCP Extension."